A log-explainer tool built on the Anthropic Java SDK streams answers from `/v1/messages` and wraps each call in a handler for `PaymentRequiredException`, the Java class for a `402`. One customer's explanation ends midway, and that handler never runs.

The tool bills customers through linked billing in Claude Platform OAuth (beta). When `linked_organization_billing_unavailable` cuts a streamed reply, the HTTP status is already `200`, so the `402` class doesn't catch it. The Claude API sends the failure inside the stream as an `error` event with these values:

- `error.type` is `billing_error`
- `error.details.error_code` is `linked_organization_billing_unavailable`

Keep the exception handler for refusals that come before a reply starts, and add handling for this in-stream error. A mid-reply cut usually means the customer's credit ran out, though suspension is possible, so ask them to buy credits or check their account.